`repository_not_available`, read from `error.details.error_code`, belongs to the repository errors of the Claude Tag API, which is in beta and open to Claude Enterprise organizations only. Its HTTP status is `400`, and its message reads:

```text
an entry names nothing that Claude's GitHub App reaches in a GitHub organization connected in claude.ai; `details.repositories` lists each one
```

The trigger is an added repository entry in a request that changes a Bundle's repositories. An entry is added when a current read doesn't show it in the same list.